**Q: One customer-billed request in a message batch: does the whole batch fail?**

No, the refusal is limited to that request. Linked billing, which is in beta, lets a customer pay for Claude usage in your product through their own Claude organization, but Message Batches can't bill a customer. Suppose a batch holds 200 requests and one of them is marked for the customer to pay. That one gets an `errored` result with an `invalid_request_error`, and nobody is billed for it. The other 199 run as usual.

Those remaining requests are ones that your organization pays for, because they set `bill_to` to `self` or have no `billing_policy` field. They're billed to you as usual.